`Anthropic::Client.new`, the constructor in the Anthropic Ruby SDK, takes a `proxy` option. Ruby is the exception among the Anthropic SDKs on replacing the HTTP client, the component that sends requests over the network. In Python you can swap it at client creation with `http_client`, and in TypeScript with `fetch`, but that replacement isn't offered in the Ruby SDK.